**Q: If a Claude model with preserved thinking shouldn't have its history edited, how am I supposed to handle new instructions and long conversations?**

Use two Claude API features: mid-conversation system messages and server-side context management. On Claude models with preserved thinking, they take the place of editing earlier messages, rebuilding the system prompt or tools, and summarizing earlier turns in place. Those client-side changes are the ones to avoid, because each invalidates every thinking block that comes after it, and the request can then get a 400 error. So leave what you've already sent as it is, keep appending each assistant turn exactly as the API returned it, and move your rewriting and summarizing logic over to these two features.